**Q: So my MCP server has grown into one giant index.ts, with API calls, schemas and tools all mixed together. How does Anthropic's mcp-builder skill suggest splitting it up?**

Its Node/TypeScript guide, which covers v1 of the MCP TypeScript SDK, divides `src/` into six parts:

```
src/
├── index.ts
├── types.ts
├── tools/
├── services/
├── schemas/
└── constants.ts
```

`index.ts` stays as the main entry point and holds the `McpServer` initialization. TypeScript type definitions and interfaces move to `types.ts`. Tool implementations go in `tools/`, one file per domain. API clients and shared utilities belong in `services/`, and Zod validation schemas belong in `schemas/`. Shared constants such as `API_URL` and `CHARACTER_LIMIT` go in `constants.ts`. In your case, the API calls would go to `services/`, the schemas to `schemas/`, and the tools to `tools/`.